Curators at a museum cannot use the skills in an updated exhibit-label plugin, and the developer's log shows a "service unavailable" reply to the upload. He assumes the files were rejected.

They were kept. In Claude Platform's Plugins API, a `503` with `error_code: "registration_pending"` means the upload was stored, but the server did not finish registering the new version's skills with claude.ai. Registration is the step that makes skills usable by members. Only an upload to a plugin that is not pinned, meaning not held on a chosen served version, can return this error.

The remedy is to upload the same files once more, which runs the registration again. It has a cost: it stores another identical version, normally served at once, and content scanning can then withhold the plugin, so members can lose it.